**Feedback categories in `tres-request-skill-update`**

`tres-request-skill-update`, the feedback skill of the TRES Finance plugin for Claude Code, sorts what users say into seven categories: Bug report, Feature request, Improvement, New skill idea, MCP / data issue, Positive feedback and General feedback. The last is the catch-all for anything else, such as workflow friction, confusion, documentation or onboarding.